"Why does letting students in work most of the time, but fail when the tutor is quick?" asks a developer at an online tutoring company. His app is built on the Zoom Video SDK for web, holds students in a custom waiting session, and sends a message that moves them to the main session.

Timing explains the pattern. According to the Video SDK web troubleshooting guide in the partner-built Zoom plugin, the command channel, which carries that transfer message, does not replay history. A customer who was not yet fully in the waiting session when the message was sent misses it, and finishing the join a moment later does not bring it back. A tutor who admits a student who is still connecting can therefore leave that student waiting. The guide's remedy is backend transfer state that the customer can fetch after join.